**First request settings for a refactoring bot**

An engineer at a bike-share company is building an agent that refactors backend services over many tool calls. He has picked Claude Opus 5.6 and copied request values from a small chatbot project, which he doesn't trust for long coding work.

For agentic coding on Claude Opus 5.6, the recommended starting point has three parts: `output_config.effort` at `medium`, `max_tokens` at 128,000, and a streamed response.

```json
"max_tokens": 128000,
"output_config": {"effort": "medium"}
```

Effort is the main control over how much the model thinks, and `medium` is its default. The large `max_tokens` matters because thinking counts toward that limit even when the thinking isn't returned, so a smaller limit can cut off a long turn. Since `medium` is only a starting level, he should also test others, including `low`, on his own refactoring tasks.